Some organizations want developers to reach an LLM gateway from Claude Code by signing in with company accounts instead of using a gateway key. This works if the gateway accepts tokens from the company's identity provider and the administrator delivers configuration through managed settings. Developer machines must also run v2.1.347 of Claude Code or a later version. With those requirements met, the setting to distribute is `inferenceIdpOidc`.